# Questions about Claude Code's launcher coverage

`CLAUDE_CODE_PROCESS_WRAPPER` names a launcher, such as a corporate sandbox script, that Claude Code v2.1.208 or later runs in front of processes started from its own binary. Windows ignores it.

**We already wrap `claude` on `PATH`. Is the variable redundant?**
No. The background service and the agent view sessions it hosts launch from the binary's direct path, so a `PATH` wrapper is never consulted for them. Set the variable, or the `processWrapper` setting on v2.1.210 or later.

**Are idle and restarted sessions wrapped too?**
Yes. Coverage includes the on-demand background service behind `claude agents` and background sessions, each agent view row's terminal host and session, and the warm standby sessions. Sessions respawned after an update or crash also pass through the launcher, as does Claude Code's relaunch to finish an update, agent view's restart-for-update action included.

**Does anything involving tmux escape?**
The relaunch triggered by `--worktree` together with `--tmux` does, because the multiplexer opens that pane instead of Claude Code's binary.

**What about Claude in Chrome?**
Its native-messaging host is launched by the browser, which puts it outside the launcher.

**Is the VS Code chat panel included?**
Not by the variable. Point `claudeProcessWrapper`, in VS Code's user or remote settings, at the launcher or at a script that adds the launcher's arguments. Expect other behavior to change with it, such as the permission mode a session starts in.

**Why can't we find `claude bg-spare` in Activity Monitor anymore?**
That label and `claude bg-pty-host` disappear from Activity Monitor and `ps` once the launcher's `exec` rebuilds the argument list. It is only a side effect. The helpers are otherwise unchanged, and Claude Code tracks them by binary path instead of display name.